Architects upload floor plans as text descriptions to a review tool built on Claude Opus 5.6. The tool streams the response and expects the reasoning summary to trickle in. Instead the pane stays blank for a long while, and on the biggest plans the connection drops. The developer hunts for a parameter that sends the summary sooner.

No request setting does that. On Claude Opus 5.6 and Claude Sonnet 5.6, each summary arrives after the reasoning ends, so the wait is expected and the tool should keep the stream open.

The dropped connections need a fix on the developer's side. When a Claude API stream times out while Claude thinks, the client or proxy should reset its timer on every event it receives, or use a longer timeout.